**Q: A colleague mentioned LogMeIn Resolve while we were browsing Claude connectors. What kind of product is it, and who is it meant for?**

LogMeIn Resolve is a platform for managing devices that combines two categories: unified endpoint management, abbreviated UEM, and remote monitoring and management, abbreviated RMM. It is built for two audiences, internal IT teams and managed service providers (MSPs). Your colleague probably saw it because it has a connector in the Claude marketplace on claude.com. That listing summarizes the connector as a way to manage devices, tickets and alerts, start remote support, and connect Resolve with other tools from inside Claude. Product information about Resolve itself is at logmein.com/products/resolve.